**All I have is a one-line task: "Build a DCF model for Costco in .xlsx." How many criteria does a first-draft rubric need, and about what?**

Aim for 5-10 concrete criteria, drafted from the task description. For an outcome in Claude Managed Agents (beta), a starter rubric should cover the artifact's format, its required content and its quality floor. Mark it as a draft and tune it later. Having no ready-made rubric is not a reason to leave out the `user.define_outcome` event. A Python starting point:

```python
# Starter rubric: tune before relying on it
RUBRIC_MD = """
- The deliverable is an .xlsx file
- Revenue projections use 5 years of historical data
- The discount rate is stated
- A terminal value is calculated
- No cell shows a formula error
"""
```

Send it as `"rubric": {"type": "text", "content": RUBRIC_MD}`. A separate grader scores each line independently.